**Q: Doesn't the cost table from `/vendor-review` in Anthropic's Operations plugin only show the first year?**

No, it totals both Year 1 and 3-year cost. The output template of the `/vendor-review` skill, in the Operations plugin of anthropics/knowledge-work-plugins, lays the table out like this:

```markdown
| Component | Annual Cost | Notes |
|---|---|---|
| License/subscription | $[X] | [Per seat, flat, usage-based] |
| Implementation | $[X] | [One-time] |
| Support/maintenance | $[X] | [Included or add-on] |
| **Total Year 1** | **$[X]** | |
| **Total 3-Year** | **$[X]** | |
```

Three component rows come before the totals. License/subscription is noted as per seat, flat or usage-based. Implementation is noted as one-time. Support/maintenance is noted as included or add-on.